A game studio has an overnight agent that ports a large engine codebase to a new rendering library. It runs on Claude Fable 5.2 with default settings and sometimes stumbles on the hardest modules. One engineer proposes setting the model to its deepest reasoning for everything.

The effort parameter controls thinking depth, and Claude Fable 5.2 has two levels above the default of `high`. They serve different purposes.

`xhigh` is the step up for the hardest long-running coding and agentic work, in cases where a gain has been measured. The studio should compare `high` and `xhigh` on the difficult modules and adopt `xhigh` where results improve.

`max` is reserved for measuring the model's ceiling and for the rare task where time and tokens don't matter. A one-time run at `max` can show the studio that ceiling, but routine nightly jobs don't match that description.